**Measuring the tokens an installed Claude Code plugin adds**

How many tokens does an installed plugin add to each Claude Code session in which it's enabled? That figure is printed on a line labeled `Always-on`. To learn which skill or agent in the plugin is the largest contributor, read the rows that break the output down by component. Both come from one command that you run in your shell with the plugin's name: `claude plugin details <name>`.